Script notes are the product at a small screenwriting service, which sends Claude many questions per screenplay in bulk jobs. Savings on the repeated screenplay text are disappointing. Only some requests mark it for reuse, jobs go out with long gaps, and each request quotes a different excerpt.

The service uses prompt caching inside the Message Batches API, where cache hits are best-effort because requests are processed asynchronously and concurrently. Three practices raise the likelihood of a hit:

1. Put identical `cache_control` blocks, such as `"cache_control": {"type": "ephemeral"}`, in every Message request in the batch.
2. Keep requests flowing steadily so that cache entries don't expire after their 5-minute lifetime.
3. Structure requests to share as much cached content as possible.

Here that means one marked copy of the screenplay in all requests, with only the question changing.